`/number_management/numbers` is the path for phone numbers in the Zoom Number Management API. GET lists phone numbers and DELETE deletes them. Adding a `{phoneNumberId}` segment addresses a single number, which GET retrieves and PATCH updates. The Zoom plugin for Claude records these four operations with their operation IDs:

```
GET    /number_management/numbers                  listPhoneNumbers
DELETE /number_management/numbers                  DeleteNumbers
GET    /number_management/numbers/{phoneNumberId}  getPhoneNumber
PATCH  /number_management/numbers/{phoneNumberId}  updatePhoneNumberDetail
```